**Adding a new external key config in the Claude API**

To add an external key config for an organization, a caller of the Claude API sends a `POST` request to the base path of the External Keys endpoints. Ownership follows the caller: the config that results belongs to the organization making the request.

```
POST /v1/organizations/external_keys
```

In the beta organization reference of the Claude API, this operation is named Create External Key and is described as "Create an external key config owned by the caller's organization."